A lawyer who practices alone takes cases on contingency, answers her own client calls and writes every motion herself. She needs a setup that covers both the business of her office and the writing. In the litigation-legal plugin from the anthropics/claude-for-legal repository, the `/cold-start-interview` skill gives the role `solo` two paths in sequence.

First comes the Solo path, Sections S1–S3: caseload, client expectations, contingency or retainer economics, and office management. Next comes the Firm-associate path, Parts A–D, because solo practitioners still write briefs and work cases. The skill tells Claude not to run the In-house path for her. Reserves, ASC 450, board memos and settlement-authority ladders up to a general counsel (GC) are, in the skill's words, "not the right frame for a solo practice."